# How to add a slash command with a Claude Code mod

This recipe adds a `/tally` command to Claude Code (v2.1.287 or later) through a mod, a plugin whose hooks module registers event handlers called hooks. A command takes two hooks: one to declare it and one to respond to it. The code is JavaScript, saved as `first-mod/hooks/register.js`.

```javascript
let calls = 0

export function register(on) {
  on('session.start', async ($, e, next) => {
    await $.command.register({
      name: 'tally',
      description: 'Show how many tool calls Claude has made',
    })
    return next(e)
  })

  on('command.run', { command: 'tally' }, async () => {
    return { text: 'Claude has made ' + calls + ' tool calls since this mod loaded' }
  })
}
```

**Declare the command.** Call `$.command.register` with a name and description inside a `session.start` hook. That event fires as the session begins, ahead of your first prompt, and fires again whenever the mod reloads. End the hook with `return next(e)` so the session starts normally.

**Answer the command.** A `command.run` hook returns an object whose `text` is printed in the transcript, and it doesn't call `next`. The object `{ command: 'tally' }`, given as the second argument to `on`, is a matcher: a filter that restricts the hook to `/tally`.

**Check it from the shell.** You don't need an interactive session to try the command. Run it in non-interactive mode:

```bash
claude -p "/tally" --plugin-dir ./first-mod
```

```text
first-mod: Claude has made 0 tool calls since this mod loaded
```

The `first-mod:` prefix isn't in the hook's string. Claude Code adds the plugin's name before a command's text.